**Q: I've looked over plenty of plugins and like to know what fires on which event. Which hooks come with XMemo for Claude?**

The XMemo plugin, which gives Claude a user-owned memory shared with other AI tools, includes seven hooks. A hook here is a component that runs at a particular event. The marketplace listing states the timing for four of them: `PreCompact` runs before a conversation is compacted, `SessionStart` runs when a session starts, `SessionEnd` runs when a session ends, and `Stop` runs when Claude finishes responding. The other three hooks, `PostToolBatch`, `StopFailure`, and `TaskCompleted`, appear in the listing by name only, without a description.